# Questions and answers: why my cost numbers look wrong in the Python Agent SDK

These answers concern `ResultMessage`, the final result message in the Python Agent SDK (`claude-agent-sdk`), and its `model_usage` dict of per-model usage.

**Why does `entry["input_tokens"]` fail on a `model_usage` value?**
The keys there are camelCase, because the SDK passes each value through from the CLI without changes. Use `inputTokens`, `outputTokens`, `cacheReadInputTokens`, `cacheCreationInputTokens`, `webSearchRequests`, `costUSD`, `contextWindow` and `maxOutputTokens`. For type hints, write `from claude_agent_sdk.types import ModelUsage`, which imports the TypedDict.

**Why is my session total far too high?**
You may be summing results. In streaming input mode, both `model_usage` and `total_cost_usd` are running totals across turns. If three results reported 0.10, 0.25 and 0.40, the session's figure would be 0.40, not 0.75. Read the latest result.

**Why does a resumed call start above zero?**
Resuming a session brings in the totals restored from its earlier calls, and the new call counts them.

**Should I add `thinkingTokens` to `outputTokens`?**
No, since `outputTokens` already includes them. `thinkingTokens` requires Python Agent SDK 0.2.150 or later, whose bundled CLI records it. The key is missing until a turn has run on a Claude Code version that records it, and the TypedDict doesn't declare it.

**How do I know which prices produced `costUSD`?**
`costUSD` is a client-side estimate, and `costBasis` reports the table that priced the model's latest request. `list` means list price, `managed` means a `modelPricing` table, and `unknown` means the model ID matched neither. The key needs Claude Code v2.1.246 or later, may be absent, and is also undeclared on the TypedDict.

**How do I read those two keys safely?**
Use `.get()`:

```python
for name, entry in (message.model_usage or {}).items():
    print(name, entry.get("thinkingTokens"), entry.get("costBasis"))
```